**Organization use setting on AWS and Anthropic-managed Google Cloud**

The organization use setting for Enterprise Frontier Safeguards (EFS, beta) has two values, internal use and customer use. On Claude Platform on AWS and on Claude Models on Google Cloud (Anthropic managed), the Verification Portal doesn't ask for it during setup. The company instead asks its Anthropic account team, or contacts support, to set the value. On Claude Platform, by contrast, the portal's setup prompts include the question.